**When an auto-fixed Sentry issue gets resolved**

Resolution comes at the end of a chain with a human in the middle. First a Claude Managed Agents session proposes a fix as a pull request, then a person reviews and merges it, and finally Sentry marks the issue resolved once the merge commit is part of a release. The pull request names the issue in a line containing its short ID, such as `Fixes SHOP-1A`. This is how the sentry-autofix quickstart in the anthropics/claude-quickstarts repository closes out a production error.